`message.Content` in the Anthropic C# SDK is the set of content blocks that the Claude API sends back from `client.Messages.Create`. A `foreach` loop visits them one at a time. On each block, `TryPickText(out var textBlock)` reports whether a text block was obtained, and after a true result the program reads `textBlock.Text`.

```csharp
foreach (var block in message.Content)
{
    if (block.TryPickText(out var textBlock))
    {
        Console.WriteLine(textBlock.Text);
    }
}
```